Noor maintains an Android app for an online book club, and she is writing the screen that shows the other members during a video discussion. Her question is when the app should draw those participants.

The Android Lifecycle Workflow page in the Zoom plugin for Claude ties this to events. Step five of its operational sequence for the Zoom Video SDK is "Render remote users when events indicate media state changes." Remote users are the other people in the session, and rendering means displaying them on screen. The trigger for rendering is an event that signals a change in media state.

Noor puts her drawing logic where the app handles those events. The earlier steps prepare for it: the app registers core listeners when it initializes the SDK, joins the session, and starts its own camera and microphone after a successful join. The flowchart labels this stage "Handle remote user/media events".